**Is data extraction a separate Claude product?**

*I went looking for a dedicated "extraction" service and came up empty. I have blocks of invoice text and want the customer name and total as values in my program. What am I supposed to use?*

Use structured outputs on the Claude API. That feature makes Claude's response follow a JSON schema sent with the request, which is exactly what extraction needs. List the fields you care about in the schema, put the unstructured text in the message, and you get back fields that application code can read. For an invoice, the schema could cover the invoice number, date, customer name, line items and total. Invoices are one example: the feature is meant for turning unstructured text in general into readable fields.